A game studio keeps a mixed fleet: Linux build servers, a Mac on arm64, and a Windows machine for packaging. Tomasz, the build engineer, wants to know which ones his team can have Claude work on over SSH.

With SSH remote sessions in Claude Desktop, the Claude Code engine runs on the host, so each machine must be a supported platform. That means Linux or macOS on x86_64 or arm64, or Windows on x64 or arm64. Claude Code's own system requirements apply as well. Tomasz should also confirm that each host has a POSIX shell, or PowerShell on the Windows machine. For git features, `git` has to be on the path.